An IT manager at a game studio splits Claude API usage by key, workspace and person for a monthly review. Her script drops rows with a blank identifier, and her totals come out too low.

Those rows hold real usage. In the legacy Messages usage report, `GET /v1/organizations/usage_report/messages`, an identifier can be `null` even when `group_by[]` includes that field. `api_key_id` is `null` when the request did not use an API key, as with usage in the Claude Console or from most Claude Managed Agents sessions. `workspace_id` is `null` for the default workspace. `account_id` is `null` when no user account made the request.

She should keep these rows and label them, for example as "no API key", "default workspace" and "no user account". Each field is also `null` whenever the report is not grouped by it. New integrations should use `GET /v1/organizations/analytics/usage`.